**Sorry if this is basic, but what does "relay authenticated" actually mean in the MCP tunnel logs? A teammate mentioned it and I don't know where to look.**

It means that Anthropic accepted the connect token of your Claude Enterprise MCP tunnel. The message comes from the `tunnel-client` container in the gateway pods, so on Kubernetes you select those pods by label and name that container:

```bash
kubectl -n mcp-tunnel logs -l app.kubernetes.io/component=gateway -c tunnel-client --prefix --tail=-1 |
  grep -E "relay authenticated|at capacity"
```

In a healthy result, the `relay authenticated` lines list your route names and no `at capacity` line appears. The message doesn't confirm the domain or the certificate. Only a tool call through the tunnel proves that those two are correct.